# Choosing a `deploymentMode` value for Claude Desktop

The Claude Desktop key `deploymentMode` decides whether the app runs only on an organization's third-party setup, only signed in to Claude.ai, or as each person chooses at sign-in. It is an enum with three values, available since version 4.16336.0. Earlier versions do not read it.

**Choose `3p` when everyone should stay on the third-party setup.** The app remains on the connection that the configuration names and offers no Claude.ai sign-in. The value depends on a connection being there: when the configuration names none, Claude.ai sign-in opens. To block that sign-in, name a connection.

**Choose `1p` when everyone should use Claude.ai.** The app always uses Claude.ai sign-in, even where the configuration names a connection. Users get no Claude API account sign-in and cannot use a setup of their own.

**Choose `any` when the decision belongs to each person.** It behaves the same as leaving the key unset.

Check the spelling before you deploy, because a misspelled value counts as `3p`.

## Where to put the key

`deploymentMode` can be set only in an MDM (mobile device management) profile or in the local configuration file. Claude Desktop ignores it in the response of a bootstrap server, the server that can return most other configuration keys, and the Admin Console does not offer it.

The location also determines how firm the setting is. In an MDM profile, `3p` or `1p` blocks the device from moving to an organization that configures Claude Desktop in the Admin Console. In a user's own saved configuration, the user can change the value, so an administrator who wants the mode to hold should deliver it in the MDM profile.